**How Spellbook changed the hours in a contract**

Spellbook is a legal AI company whose agents, powered by Claude, draft and review contracts inside Microsoft Word. Anthropic's customer case study on the company measures its effect in lawyer time. An agreement that took 10 hours of work took about one hour with Spellbook. Scott Stevenson, Spellbook's CEO and co-founder, called the change "a true 10x efficiency improvement."

The 10-hour baseline came from manual work. Before large language models, Stevenson said, lawyers reviewed 50-page contracts in Word, read every line to find issues and mistakes, edited by hand, and copied and pasted between agreements. At a top firm where a partner bills $1,000 an hour, a single agreement of that kind was a $10,000 document.

The case study also describes where the recovered hours go. By its account, lawyers can spend them on the reasons they got into law, which it lists as judgment, negotiation, and strategy.

Stevenson tied this shift to how lawyers feel about their work, drawing on people he knows. "A lot of my lawyer friends were really not that happy with their jobs before AI," he said. "They would spend 10 hours a day copying and pasting documents. Now they're like, 'I actually love my job.'" His overall view was stated as an opinion: "I think it's the best time ever to be a lawyer."

Two different 10-hour figures are in play. One is the time that a single agreement could absorb, and the other is Stevenson's description of a working day spent copying and pasting.